**Which CRMs does the Anthropic sales plugin cover?**

The sales plugin in Anthropic's knowledge-work-plugins repository includes servers for four: HubSpot, Salesforce, Close and Monday. Salesforce carries a condition. It needs setup at the organization level, with an admin enabling the connector in Claude before people can sign in.

Four more products are named as other options for the CRM category: Pipedrive, Attio, Zoho CRM and Copper. They are not among the included servers, but the plugin's skills refer to the category rather than to a product, so any connector in that category works. In the placeholder naming shared across the repository's plugins, this category is written `~~CRM`.